For a batch of Claude requests created on March 1, the deadline for downloading the answers falls 29 days later, on March 30. The clock starts when the batch is created, not when processing finishes. An application that needs the answers beyond that date should save its own copy in time. This 29-day availability window is the rule for results of the Message Batches API.